**Q: How do I get preserved-thinking numbers for traffic that Claude Fable 5.2 won't accept even after cleanup?**

Measure it on the model it runs today, provided that model performs the check. Preserved thinking verifies that replayed `thinking` blocks match the system prompt, tools and messages that produced them, and only some models run it.

Two request features return a 400 on Claude Fable 5.2 that converting a captured request cannot avoid. One is a `computer_20251124` tool on any platform other than Amazon Bedrock. The other is an advisor other than `claude-fable-5-2` or `claude-mythos-5-2`. For example, such traffic running on Claude Opus 5.5, which has preserved thinking, is measured on Claude Opus 5.5.